`requireScopes`, the example scope-checking middleware in the Authorization Patterns reference of the Zoom plugin for Claude, is applied per Express route. The example `GET /api/meetings/:id` route uses `requireScopes(['meeting:read'])`. The example `POST /api/users/:id/meetings` route needs more than one scope and uses `requireScopes(['user:read', 'meeting:write'])`. In the code below, `getMeeting` is the example's call to fetch the meeting.

```javascript
app.get('/api/meetings/:id',
  requireScopes(['meeting:read']),
  async (req, res) => {
    const meeting = await getMeeting(req.params.id, req.headers.authorization);
    res.json(meeting);
  }
);
```